Did any clearing actually happen on this request, and how much was removed? For a Claude API call that uses context editing, the beta feature that clears tool results or thinking blocks before the prompt reaches Claude, the Messages API response answers both questions. Next to `content` and `usage`, it reports the edits that were applied and gives figures for the cleared content and input tokens. That report is the `applied_edits` array inside the response's `context_management` field.